An agent built on Claude can lose quality after a new set of packaged instructions is added to it. The addition might activate on the wrong requests, clash with packages already in use, or give Claude weak guidance. These packages are Agent Skills, directories built around a `SKILL.md` file. The safeguard for an organization is a firm rule that no Agent Skill goes into production until it has been through evaluation.